**Getting your format and a faster review from Claude Cowork**

Reviewers of an engagement survey brief benefit from knowing which parts to check first. Appending "flag anything you're not confident about" to the Claude Cowork prompt gives them that starting point. A separate concern is whether the draft is organized and worded the way your team prefers. Claude will follow the structure and voice of an example placed in the working folder alongside the survey files, so put one there that you like.